**Requirements: risky tools in a Claude API agent that uses async tools**

*Definitions.* An async tool returns its result later in the conversation than its call, possibly much later; a result delivered that way is a late result. A risky step is an action such as a deploy, a refund or a payment that needs an approval or a check first.

**R1. The application enforces the precondition.** Claude does not pause while a call runs and can invoke the risky tool before the approval or check has passed. Its interpretation of a tool result is therefore not the control.

**R2. Calls are refused by default.** The tool's function declines to act until the application's records show a passed approval or check.

**R3. Records have one kind of author.** They are filled by the approver or the checking system itself. Nothing that Claude sends, and no text that a tool passes along, is written to them.

**R4. Sensitive values come from records.** A payee, address or URL is not used straight from Claude's call. Either design is acceptable:

- The tool accepts an ID and looks the value up.
- The tool compares the supplied value with a list that the application keeps.

**R5. Refunds follow the ID design.** The `issue_refund` tool takes only the refund's ID. Its payment code reads the amount and the payee from the application's record of that refund and pays each refund only once.

**R6. Delivering late results is not consent.** Once Claude has ended its turn, the application may send a `user` message made up solely of late results. No user authored that message, so a risky call in Claude's next response gains no approval from it.